`shs-ws-<session_id>` is the name pattern of the per-session Docker volume that holds `/workspace` in the self-hosted Docker demo of Anthropic's claude-quickstarts repository. A session's container exits after the session idles, but the volume remains. Sending the session another message with `ant beta:sessions:events send` brings up a new container that picks it up with the same `/workspace`. Volumes belonging to dead sessions are cleaned up with `docker volume rm`.